**How many different things could explain a Claude loop whose cache writes match the transcript length on each call? I want the list before I debug.**

There are three. A healthy Claude API loop writes only what the last turn added, so `cache_creation_input_tokens` near the full conversation size on every request is an unhealthy signature with these possible explanations:

1. The prefix is being rewritten upstream of the cache breakpoint.
2. Thinking is enabled on a model that strips prior-turn thinking blocks, which invalidates the cache server-side.
3. A single turn appends more than 20 positions, pushing the previous cache entry out of the 20-block lookback window. Parallel tool-call runs collapse to one position.

Payload diffs and cache diagnostics (the server-side request comparison) can localize only the first. Rule out the other two beforehand from the model and the turn shape.